Picture two follow-up turns on the Claude Messages API, each sent with a real `previous_message_id`. One reads tens of thousands of tokens from the prompt cache, and the other reads none. The first is a cache hit; the second, if its request matched the previous one, had no cache entry to read. Cache diagnostics returns the same value for both, `diagnostics: null`, and only `usage.cache_read_input_tokens` distinguishes them.